**Q: Our org reaches Claude through a cloud provider, not api.anthropic.com. Does that mean I can't check a workspace's rate limits by API?**

You can. The Claude API's List Workspace Rate Limits endpoint, `GET /v1/organizations/workspaces/{workspace_id}/rate_limits`, is also callable on Claude Platform on AWS and on Google Cloud (Anthropic managed). What changes is the base URL and the way you authenticate.

On Claude Platform on AWS, the host is `aws-external-anthropic.$AWS_REGION.api.aws`, and the request is signed with AWS SigV4 using your AWS credentials. On Anthropic-managed Google Cloud, the host is `claude.googleapis.com`, the API path sits behind a project-specific prefix, and the bearer token is a Google Cloud access token from `gcloud`. Both routes end in the same path, `/v1/organizations/workspaces/$WORKSPACE_ID/rate_limits`.